**The "user" and "assistant" roles in the Anthropic API**

The `role` field marks who produced each message in a conversation history sent to Claude through the Anthropic API. The value `"user"` labels what the person wrote, and `"assistant"` labels a reply that Claude gave earlier. The `content` field holds the message text. In Python, with `text` as the variable that contains that text, the two formats are:

```python
{"role": "user", "content": text}
{"role": "assistant", "content": text}
```

Messages in the history must be formatted with these roles.